**Q: I filtered `anthropic_beta_telemetry_destinations` by a workspace ID and got nothing, even though we have a destination set up for all workspaces. How does the matching actually work?**

Check the ID first. In the Anthropic Terraform provider, an ID in `workspace_ids` that isn't the ID of one of your organization's workspaces matches no destination, not even one whose type is `all`. A mistyped ID would therefore give the result you saw.

For a valid workspace, a destination covers it in any of three cases: the destination's `workspaces.type` is `all`, its `include` list has the workspace, or its `exclude` list doesn't have the workspace. The data source returns the destinations that cover at least one of the workspaces in your filter.